A platform engineer, Omar, already has two proxies listening on his build machine, one for HTTP on port 8080 and one for SOCKS on port 1080. He wants to tell his sandboxed agent about them. The Python Agent SDK has a key for each in `SandboxNetworkConfig`, the dictionary passed as `network` in the sandbox settings. `httpProxyPort` sets the HTTP proxy port for network requests, and `socksProxyPort` sets the SOCKS proxy port.

```python
from claude_agent_sdk import ClaudeAgentOptions

options = ClaudeAgentOptions(
    sandbox={
        "enabled": True,
        "network": {"httpProxyPort": 8080, "socksProxyPort": 1080},
    }
)
```

Both values are of type `int`, so Omar writes plain numbers and not quoted strings. Both default to `None`, and he can set one without the other. They cover sandboxed Bash commands when `enabled` is `True` and do not restrict the WebFetch tool.